Omar, a data analyst at a cycling retailer, runs spreadsheet calculations through the Claude API's code execution tool. He wants to record details about the environment a request ran in and about any add-on abilities loaded into it, and he is unsure which types to look for.

Two objects in the Claude API beta Messages reference cover this. `BetaContainer` holds information about the container used in the request, and it applies to the code execution tool. `BetaContainerSkill` describes a skill that was loaded in a container.

The reference marks `BetaContainerSkill` as a response model, so it describes what comes back, reporting a skill that was loaded. Omar maps his log accordingly: facts about the container itself come from `BetaContainer`, and each loaded skill is represented by a `BetaContainerSkill`.